**`parentSettingsBehavior` on computers with Claude Desktop**

`"parentSettingsBehavior": "merge"` belongs next to `forceLoginOrgUUID` in Claude Code's managed settings on a computer that also runs Claude Desktop on the organization's provider. Leave out `enforceAnthropicSignIn` and `requiredMinimumVersion` there.

```json
{
  "forceLoginOrgUUID": "xxxxxxxx-xxxx-xxxx-xxxx-xxxxxxxxxxxx",
  "parentSettingsBehavior": "merge"
}
```

With this file, the computer refuses other organizations but doesn't require the organization sign-in. If `parentSettingsBehavior` is missing, Claude Code ignores the settings that Claude Desktop passes to its sessions, including the sandbox for Code sessions.